Weeks ago, an identity engineer named Kwame set a team of analysts to "Custom" in his company's Claude organization. He later turned on group mappings for the directory sync, and the analysts have since gone back to a different role without anyone touching them.

This is how Claude Enterprise plans behave when SCIM directory sync and group mappings are both enabled: each member's role is owned by the sync. A member whose role was set to "Custom" before group mappings were enabled reverts to their mapped role on the next full sync. The exception is a member who is in an identity provider (IdP) group mapped to "Custom." Kwame's fix is to place the analysts in such a group. This matters because custom roles, the permission sets that control feature access, only affect members whose role is "Custom."